PPC spend and ad networks are the advertising topics named by the tools get-websites-ppc-spend and get-website-analysis-ad-networks-agg. For segments, traffic and engagement is the topic of get-segments-traffic-and-engagement, and traffic sources is the topic of get-segments-traffic-sources. Claude users get these four tools through the Similarweb plugin, which shows them in the list of 22 tools on its Claude marketplace page.